# Which grader covers extra explanations and parse failures

Suppose a Claude API prompt asks for a regex and the response wraps it in an explanation, or asks for Python and the response does not parse. The first response fails the Format criterion, which requires only the requested code type (Python, JSON or Regex) with no explanations. The second fails the Valid Syntax criterion, which requires the code to parse as the intended language. In an evaluation of code-generating prompts, both criteria belong to the code grader.